The `gateway` mode, set through `egress.mode` in `cma-values.yaml`, routes outside traffic from self-hosted Claude Managed Agents sandboxes on Kubernetes through an egress gateway. Sandboxes reach your servers, the dispatcher and the hosts that you list. List only what the agents' commands need, because code in a sandbox can send data to any listed host that accepts uploads, such as a Git host. Omit `api.anthropic.com`: the sandboxes have no need for it, and code that brings its own Developer API key could use it to send data out.